**`verification_uri_complete` and the browser check**

`verification_uri_complete` is a URL that Claude apps gateway, the self-hosted SSO gateway for Claude Code, returns from a device authorization request. Opening it in a browser and confirming the code is the third check on a new gateway. The browser should redirect to the identity provider (IdP) sign-in page and, after sign-in, land back on the gateway with a signed-in confirmation.

If the browser never reaches the IdP, check that the IdP's redirect URI matches `https://<gateway>/oauth/callback` exactly. If it reaches the IdP but bounces back with an error, read the gateway's audit log for the reason, such as `email domain not allowed`.